Starting over with a fresh conversation doesn't require restarting the Python chatbot from the 2026-07-28 Model Context Protocol (MCP) client tutorial: entering `clear` wipes the message history held in `self.messages`. To leave the session, a user enters `quit` or closes the input stream, in which case the resulting `EOFError` ends the loop. Pressing Enter on a blank line sends nothing to Claude and just shows the prompt again. These rules are implemented in the client's `chat_loop` method.

```python
print("Type your queries, 'clear' to forget the conversation, or 'quit' to exit.")
```

```python
if query.lower() == "clear":
    self.messages.clear()
    print("\nConversation cleared.")
    continue
```